A platform engineer at a department store routes all model traffic through an internal proxy and asks whether a new store assistant can use it. The interview in `/scaffold-commerce-agent`, a command of the commerce-builder Claude Code plugin in anthropics/commerce-agents, asks exactly this: how do the commerce agent's requests reach the model? It offers three answers.

The first is the Anthropic API, which is the default when the question is skipped. The second is a cloud platform, for which `docs/deployment.md` in the repository gives the client class and model ids. The third, a gateway, fits his proxy, with one condition: it must serve `/v1/messages` with streaming. He should check that his proxy exposes that path and streams responses before choosing it. The client class and model ids are included in the plan that the command plays back before writing code.